`/stakeholder-update` generates tailored stakeholder updates as part of Product Management, a plugin found in the Claude marketplace on claude.com. The plugin's listing names three audiences for which an update can be tailored: executives, engineering, or customers. Communicating with stakeholders is one of the activities in the product management workflow that the plugin is described as covering.